An engineer at a warehouse robotics company has scripted the creation of a signing root with a 4,096-bit RSA key. He wants to use it for the link between Claude and the fleet-status service, and needs to know whether the key type will do.

For an MCP tunnel in Claude Enterprise, the allowed certificate authority (CA) key depends on the certificate option:

| Option | CA key |
| --- | --- |
| **Your own CA** | ECDSA only, with no passphrase |
| **Your own server certificate** | RSA (2,048 bits or larger) or ECDSA |

His RSA key fits **Your own server certificate**, because 4,096 bits is above the minimum. It doesn't fit **Your own CA**, which takes no RSA key of any size. Since the root is new, he should change the script to ECDSA P-384, the choice for a new CA. Under **Your own CA**, the key must also have no passphrase.